The record produced by `breakdown-to-next-report`, a skill in Anthropic's Claude for Manufacturing plugin, carries a `technician_step` field with three values. `confirmed` means the technician came back with a confirmed or corrected cause. `pending` applies while the chain waits. `skipped` means the record was folded in with no technician step, as in a test, a demo, or "put it in the report now". The output states the value in one line and the report shows it beside the cause, because "cause proposed, technician step skipped" reads differently from "cause proposed, technician still working".